A request for a correlation matrix in the Claude app (web or desktop at claude.ai) can return just the grid of variable pairs, leaving the user to interpret the uploaded CSV unaided. It can also return the grid together with Claude's read on the cells that merit attention or run against expectations. In a student survey example, one such finding was that attendance outpredicted study hours on GPA. What makes the difference is one line in the prompt: "flag anything that surprises you."